**Toggling reasoning per request inside an agent loop backfires**

A scheduler that picks a reasoning configuration separately for every Claude API request may switch it right after a tool call, just as the result is sent. Nothing fails visibly. That request simply runs with thinking off, cached messages miss, and the API can remove thinking blocks that would make the turn invalid. A tool loop counts as one assistant turn, and a turn runs with a single configuration, so wait for Claude's full response before sending a different `thinking` setting.